**Does `allowed_callers` make Claude web fetch HIPAA eligible?**

*I've shipped with web search for a while and know the direct-caller setting. Same fix for `web_fetch`?*

It fixes half. On `web_fetch_20260209` and later, dynamic filtering (which relies on code execution) is on by default, and turning it off restores eligibility for zero data retention, both Legacy ZDR and the beta Enterprise Frontier Safeguards ZDR:

```json
"allowed_callers": ["direct"]
```

HIPAA status stays the same: no version of the web fetch tool in the Claude Messages API is HIPAA eligible, and the HIPAA Implementation Guide marks it as not covered.

ZDR also doesn't govern the sites you fetch. Website publishers might retain request data, such as fetched URLs and request metadata, according to their own policies.